Anthropic's prompt evaluations course, part of the anthropics/courses GitHub repository, opens with four lessons on evals, short for evaluations that measure prompt quality. Lesson 1 is "Evaluations 101". Lesson 2 is "Writing human-graded evals with Anthropic's Workbench". Lesson 3 is "Writing simple code-graded evals". Lesson 4 is "Writing a classification eval". These are the first four of the course's nine lessons.